Your own compute, in Claude Science, includes a server, lab machine, or cluster that you connect so that code runs there. Once connected, the code can use files where they are on that machine. Some material still ends up saved in the chat: whatever Claude reads or copies from the machine, what the code prints, and figures and previews of new files.